**Q: Garbage characters inside a Base64-wrapped MCP header. Reject, or treat as plain text?**

Reject. MCP SEP-2243 (created 2026-02-04) defines how the Streamable HTTP transport mirrors JSON-RPC body values into HTTP headers, and its conformance tests cover this case with the value `=?base64?SGVs!!!bG8=?=`. The `=?base64?` prefix and the `?=` suffix are both intact, but the `!!!` characters between them are not valid Base64. The server MUST refuse the request with HTTP 400 and the `HeaderMismatch` error code, which is `-32001` in the SEP and `-32020` in the current MCP specification. An intermediary in front of the server, such as a load balancer or proxy, MAY refuse it with a 400 status code.